Agent teams is a multi-agent pattern in which a coordinator spawns multiple worker agents, called teammates, as independent processes. Teammates claim tasks from a shared queue, work on them autonomously across multiple steps, and signal completion. Anthropic recommends the pattern when subtasks are independent and benefit from sustained, multi-step work. Its example is migrating a large codebase from one framework to another, with each service assigned to a teammate and the coordinator running integration tests across the full system.